# Support reply: "A tool I added mid-session vanished after compacting"

> Our assistant runs on `claude-sonnet-5-6` through the Claude API with compaction (beta, `compact-2026-09-04`). At turn 12 we added a tool with a `role: "system"` entry in `messages`. Since compacting through turn 30, the tool is gone, and so is the effort level we set at turn 15.

Both entries were mid-conversation system messages, and both fell within the range you compacted. Such messages get summarized like any other turn. After that, their text instructions and per-message effort levels stop applying.

Tool changes are the part that can carry over. For future compactions:

- Add the `inline-tools-2026-09-15` beta header to the compaction request, so that the returned compaction block (the block holding the summary) records the changes in a `tool_changes` field.
- Return the block unmodified. The API applies the recorded changes on each request that contains it.
- Keep sending `inline-tools-2026-09-15` on every request that includes the block.

If your current block has no `tool_changes` field, no error tells you so: the API accepts the block and applies nothing. You can repair this session by stating the tool change and the effort level again in a new `role: "system"` message. Order your next request's `messages` as follows:

1. The compaction block
2. Kept turns (those following the block), if you have any
3. Your new `user` message
4. The `role: "system"` message

Position matters if you send thinking blocks back to a model with preserved thinking. A system message placed ahead of the kept turns, or among them, invalidates every kept thinking block after it.